**The first version of Claude's text editor tool**

*I inherited some code with `text_editor_20241022` in it. What is that, and what could it do?*

You are looking at the initial release of the text editor tool, the Anthropic-defined tool through which Claude works with files. It came out on October 22, 2024 with Claude Sonnet 3.5, a model that has since been retired.

Five commands provided viewing, creating and editing of files: `view`, `create`, `str_replace`, `insert` and `undo_edit`.

Three versions followed: `text_editor_20250124`, optimized for Claude Sonnet 3.7; `text_editor_20250429` for Claude 4, which removed `undo_edit`; and `text_editor_20250728`, which added the optional `max_characters` parameter. When you update the code, match the tool version to the model you plan to use.